Dele bought a secondhand M5StickC Plus that still boots into the previous owner's project. He wants to replace that with Anthropic's example desk pet for Claude and start clean.

The claude-desktop-buddy firmware is flashed with PlatformIO Core, so Dele installs that first. The basic flashing command is:

```bash
pio run -t upload
```

His stick has been flashed before, and the README of anthropics/claude-desktop-buddy says to wipe a previously flashed device first. He runs the erase and the upload together:

```bash
pio run -t erase && pio run -t upload
```

Later, once the buddy firmware is running, he can also wipe everything from the device itself. The sequence on the stick is **hold A → settings → reset → factory reset → tap twice**, where A is the front button.